**A hand-configured device loses its Claude for Government sign-in option**

A device that was set up for Claude for Government in Claude Desktop's configuration window can start offering nothing but the claude.ai sign-in after a managed profile arrives. Look at what the profile contains. One that carries something like `desktopHome` or an `otlp*` telemetry key, without the Claude for Government address, produces this screen despite the earlier in-app setup. The absent key is `bootstrapUrl`. Put it in the profile, or take the profile off the device, and have the user quit Claude Desktop fully before reopening it.